The contract-review skill in the Claude Small Business plugin reads a contract and returns three things: a plain-English summary, a red-flag list, and a marked-up redline. No connectors (links between Claude and outside tools) are required to run it; Docusign and Gmail are optional. The plugin itself is available on Pro, Max, Ultra, Team and Enterprise plans, in Claude on the web or in the desktop app.